The `list` method on `client.files` enumerates the files stored in the Claude Files API when you work in the Anthropic Ruby SDK. It pairs with `auto_paging_each`, an iterator that steps through the listed results and handles paging along the way. Like the other Files API methods in Ruby (`upload`, `download`, `retrieve_metadata` and `delete`), `list` is out of beta. It needs no beta header, but it does require SDK version 1.64.0 or later.